**Where to put a system prompt or tool list for one Managed Agents session**

In the Claude Managed Agents beta, the model, system prompt, tools, MCP servers and skills belong to the agent: `model`, `system`, `tools`, `mcp_servers` and `skills` are top-level fields when creating an agent, not when creating a session. If one session needs different values for any of them, those values go inside the session's `agent` object, whose type is then set to `agent_with_overrides`.

```json
{
  "agent": {
    "type": "agent_with_overrides",
    "id": "agent_abc123",
    "mcp_servers": [
      { "type": "url", "name": "github", "url": "https://api.githubcopilot.com/mcp/" }
    ]
  },
  "environment_id": "env_abc123"
}
```